Automatic plugin updates in Claude Desktop on third-party (3P) rely on Claude Code reaching the host of each plugin marketplace and the hosts that its plugins come from, such as `github.com`. If a firewall blocks one of those hosts, Code sessions still start. Any plugin that Claude Code can't fetch stays at its installed version.